A thesis committee member has a student's table of assumptions, each with a risk score and a test date. She wants concrete thresholds for deciding whether the plan is in trouble.

The risk assessment skill in Anthropic's bio-research plugin scores risk from 1 (very likely) to 5 (very unlikely) and lists warning signs that can be checked by counting. According to the skill, these are risk level 5 assumptions more than 2 years out, more than 3 assumptions at risk level 4-5, and the highest-risk assumptions placed at the end of the timeline. A high-risk assumption that won't read out for over 2 years is problematic, and a project needing multiple miracles should be avoided or refined.

She can run down the table, count the 4s and 5s, note any 5 beyond two years, and check whether the worst risks come last.